Quitting on every idle event would make a Claude Managed Agents (beta) client leave turns unfinished. The TypeScript reference custom tool loop looks at why the session went idle before it treats the turn as over and discards its pending calls. It also withdraws that verdict when `session.status_running`, `user.message` or `user.define_outcome` arrives later, by resetting `done` to false. The one stop reason on `session.status_idle` that keeps the loop going is `requires_action`, tested as `done = event.stop_reason.type !== "requires_action"`.